`async_tools: {"type": "enabled"}` is a setting to include on every new scheduled deployment in Claude Managed Agents (beta). A deployment creates one session each time its cron schedule fires, and this setting gives that session async tools. The effect reaches client code as well, since async tools change how a client answers calls. In a JSON request body to `/v1/deployments`, it is a top-level field:

```json
"async_tools": {"type": "enabled"}
```